**Always allow is tied to the app tool's definition**

**Always allow** is a choice that a user can save on the approval prompt for an MCP App's app tool, and it covers the tool as the developer defined it. Claude can ask again after changes such as a new name, title, description, or input schema, or a change to the server tool that opens the view. Keep definitions constant and return changing values in results. This TypeScript tool reports the open file in its result text, from a variable `openFileName` that the view maintains:

```ts
app.registerTool(
  "get_open_file",
  {
    title: "Get open file",
    description: "Report which file is open in this view.",
    inputSchema: z.object({})
  },
  async () => ({
    content: [{ type: "text", text: "The open file is " + openFileName + "." }]
  })
);
```